Without a connector to the plant's maintenance system (CMMS), an asset register export can supply the asset record and a maintenance export can supply the history, but no export is listed for the current preventive maintenance (PM) plan. Sensor data comes as a CSV, exported from the historian to Microsoft 365 on a schedule or on demand, and the manual is a PDF held in the M365 document library. What was running at the time is taken from `data-consolidate` output or a direct MES export. This input map belongs to `breakdown-diagnosis`, a skill in Anthropic's Claude for Manufacturing plugin.